Overriding a header that the `anthropic` Python SDK 1.x sets itself does not require copying the SDK's capitalization. Supplying the same name later, in any casing, replaces the earlier value. Custom headers behave identically: an entry named `x-team` replaces a preceding `X-Team`. This comes from the case-insensitive merge that 1.x applies across `default_headers`, `extra_headers`, `with_options(default_headers=...)` and the `ANTHROPIC_CUSTOM_HEADERS` environment variable, in which the later of two matching entries takes the place of the earlier one.